`/v1/chat/completions` on the Claude API ignores `user_profile_id` when it appears in the request body. To attribute such a request to an end customer, put their `uprof_` user profile ID in the `anthropic-user-profile-id` header. That header is sent the same way on OpenAI SDK compatibility requests, token counting requests and Message Batches requests as it is on Messages API requests.